**Learning when a usage limit resets during a Claude Code run**

A `claude -p` run streaming with `--output-format stream-json` can report when a usage limit it is waiting on will reset. The time arrives as Unix seconds in `resets_at`, and `rate_limit_type`, when included, says which limit it is, such as `seven_day`. Both belong to the `usage_limit` object of the `system/api_retry` event. That object shows up only on Claude Code v2.1.348 or newer, with `CLAUDE_CODE_RETRY_WATCHDOG` set, and only while the retry is waiting for the reset.